A language model such as Claude needs some way to know that "cat" and "kitten" are close in meaning, although their token IDs may be distant in the vocabulary. Models solve this by scoring every token along many dimensions, which places it at a point in space. Similar meanings produce nearby points. The multi-dimensional score behind each point is called an embedding.